The Claude Marketplace listing for Serval carries terms that apply to anyone purchasing, deploying, accessing, or using the product. Doing any of these means agreeing to comply with the provider's terms of service and with the terms of any applicable open source software licenses bundled with the product. The listing adds that providers are responsible for their product descriptions and product content, and that Anthropic does not warrant that provider content is accurate, complete, or error-free.